**One of my Claude calls came back strange and I want to report it to Anthropic. Is there an identifier I can give them? I'm calling from Python.**

Send the request ID. Most methods in the Anthropic Python SDK, `client.messages.create()` among them, return an object with a `_request_id` property. The SDK fills it in from the `request-id` response header:

```python
from anthropic import Anthropic

client = Anthropic()

message = client.messages.create(
    max_tokens=1024,
    messages=[{"role": "user", "content": "Hello, Claude"}],
    model="claude-opus-5-6",
)
print(message._request_id)  # for example, req_018EeWyXxfu5pfWkrYcMdjWG
```

Include that value whenever you report a request to Anthropic. Read it on the top-level returned object, which is `message` in this example.